**Agent SDK user here. I passed `httpHookAllowedEnvVars` through `managedSettings` and it has no effect. Bug?**

That's expected behavior. Claude Code ignores an `httpHookAllowedEnvVars` list that contains entries when it arrives through the Agent SDK's `managedSettings` option. Move it to the SDK's `settings` option, with content like this:

```json
{
  "httpHookAllowedEnvVars": ["MY_TOKEN", "HOOK_SECRET"]
}
```

The key restricts which environment variables an HTTP hook may place in request headers, such as an `Authorization` header. For a hook it covers, a variable is usable only if it appears both in the hook's own `allowedEnvVars` and in this list, merged across settings files.